**Price updates, restocks and pauses on a family id (commerce-agents merchant agent)**

Price updates and restocks in the merchant agent of Anthropic's commerce-agents must name a variant, meaning one specific option combination with its own id. When either write names a family id, the executor holds it and points at the variant ids. A request such as "all sizes up 5%" is therefore one item per variant. Pause and activate are more flexible: they may name a family or a variant, and on a family id they take every variant off sale or put every variant back on.